To learn a task's starting point, data origins, judgment points, failures and limits, Claude is given five questions for a small business owner. The first two are "What did you open first?" and "Where did that number come from?". The third is "What would make you stop and think here?". The final pair are "What went wrong the last time this went badly?" and "What would you never want this to do on its own?". Anthropic's Small Business plugin presents these as the most useful questions in `reference/capture.md` of its `build-agent` skill.